A logging layer for a travel-booking assistant flagged a Claude Messages API response as declined whenever the extra details object on it was filled in. The check worked for months. After the team turned on Resumable Messages, every single response was logged as declined.

The object in question is `stop_details`. By default it is populated only for refusals and is `null` for every stop reason other than `refusal`, which explains why the shortcut seemed sound. Resumable Messages changes that: with it on, every response carries `stop_details`, and the object's `type` repeats the value of `stop_reason`. A non-null object then says nothing about whether Claude refused.

The fix is to compare `stop_reason` with `"refusal"`, which identifies a refusal whether Resumable Messages is on or off. Code that reads fields from `stop_details` still needs a `null` check when the feature is off.